# How to Get Raw Audio Flowing in a Zoom Meeting SDK Bot

These steps follow the Meeting SDK Bot (Linux) guide in the partner-built Zoom plugin (anthropics/knowledge-work-plugins repository). They begin once the bot has joined.

1. **Wait for the status.** Act when `onMeetingStatusChanged` delivers `MEETING_STATUS_INMEETING`.

2. **Fetch the controller.** Return early if the pointer is null.

```cpp
IMeetingRecordingController* recordCtrl =
    meetingService->GetMeetingRecordingController();
```

3. **Check permission.** Call `recordCtrl->CanStartRawRecording()` and stop unless it returns `SDKERR_SUCCESS`. For this failure, the guide's sample suggests checking whether the Raw Data entitlement is enabled in Admin settings.

4. **Turn on raw data.** Call `recordCtrl->StartRawRecording()`, and again stop on any result other than `SDKERR_SUCCESS`.

5. **Subscribe.** With both calls successful, the bot subscribes to raw audio and video. The audio half uses an `IZoomSDKAudioRawDataDelegate`, the object through which PCM audio data reaches the bot:

```cpp
IZoomSDKAudioRawDataDelegate* audioDelegate = new MyAudioDelegate();
SDKError audioErr = meetingService->GetMeetingAudioController()
    ->GetMeetingAudioHelper()
    ->subscribe(audioDelegate, true);  // true = mixed audio
```

The second argument, `true`, requests mixed audio.

6. **Store the data yourself.** The guide flags as important that `StartRawRecording()` does not create a file. The method only opens access to the raw audio and video streams, and persisting a recording after the raw data arrives is left to the developer.